A platform engineer at a logistics company has created an encryption key in the company's cloud key management service (KMS). She wants Claude Workspaces to encrypt their data under it, and she needs the first API call that makes the key known to her Anthropic organization.

The call is Create External Key, a beta endpoint of the Claude API: `POST /v1/organizations/external_keys`. It creates a CMEK external key config, a record of the KMS provider identity and auth coordinates for her key. The organization that makes the call owns the new config, and Workspaces then attach to it.

The endpoint accepts an optional `anthropic-version` header, which she can send like this:

```bash
-H 'anthropic-version: 2026-10-21'
```

Creating the config does not put it to use. The encryption path uses only an attached config, meaning one that a workspace uses to encrypt its data.